Near the start of a research task, Ikechukwu's agent sent Claude a PDF of survey results. Hundreds of tool calls later, the conversation has been condensed, and the report now needs Claude to read a chart from that PDF. He expected the file to still be available.

The agent uses server-side compaction, a Claude API beta feature turned on with the header `compact-2026-09-04`. It replaces older messages with a summary that Claude writes. That summary is plain text, so images and documents in the old messages don't carry over. Claude knows only what the summary says about the survey and can no longer see the chart itself.

The agent's next request should include the PDF again. The same rule applies to any image or document from before the summary that a later request depends on.